**If Claude calls my weather tool for two cities, how does each answer get linked to the right call?**

*Total beginner with the Anthropic Java SDK. Both calls have the same tool name, so that can't be it.*

The link is the call's ID. In the beta messages API, each tool call is a `BetaToolUseBlock` with an `id()`, and you copy that value into the result with `toolUseId(...)`. Then wrap the finished block with `BetaContentBlockParam.ofToolResult(...)` so it can go into a message:

```java
BetaContentBlockParam resultBlock = BetaContentBlockParam.ofToolResult(
    BetaToolResultBlockParam.builder()
        .toolUseId(toolUseBlock.id())
        .contentAsJson(result)
        .build());
```

`toolUseBlock` is the call you are answering, and `result` is the object your tool returned for it. Build one such block per call, and send them back together in one user message.